# Choosing a Claude Code version for plugin validation tooling

Parts of `claude plugin validate` have different minimum versions of Claude Code. A team that builds tooling on the command can pick its minimum from the newest feature it depends on.

| Need | Feature | Minimum version |
| :- | :- | :- |
| A report as one JSON object | `--json` | v2.1.259 |
| `.catch` coverage for mod hooks | `gatingHooks` | v2.1.290 |
| README install-line advice | `advice` | v2.1.295 |
| Checks against Anthropic's directory | `directory`, `--profile directory` | v2.1.305 |
| Components and hooks code | `provides`, `modules`, `wasm` | v2.1.326 |
| Hosts that the plugin names | `hosts` | v2.1.328 |

**If you maintain mods.** A mod is a plugin whose code registers event handlers. Some of its hooks, such as a `tool.call` hook, can refuse an action. `gatingHooks`, found under `contents`, shows whether each such hook has a `.catch` handler, using `module`, `pattern`, `hook` and `hasCatch`. Moving to v2.1.326 adds two more fields under `contents`. `modules` carries one item per hooks module, with fields such as `hooks` and `uses`, or `null` when the code that loads is unknown. `wasm` is the WebAssembly each hooks module compiles.

**If you submit to Anthropic's directory.** This command exits `1` on a problem that would get a submission refused, with a verdict line starting `Validation failed (--profile directory`:

```bash
claude plugin validate ./my-plugin --profile directory
```

**If you review where a plugin connects.** The top-level `hosts` field gives `named` hosts and `unread` plugin parts that could reach others. It's `null` when the run can't list them. A plugin can reach hosts missing from this field, so it doesn't work as a complete list.